A technician automating gauge readings knows that worked examples help with text prompts and wonders whether they help with photos. The Claude Cookbook vision best-practices notebook (May 8, 2024, with code set to `claude-opus-5-5`) says that few-shot examples improve accuracy on visual tasks as well. Few-shot prompting means showing solved cases first: with the Anthropic Python SDK, a user turn with an image and question, then an assistant turn with the right answer.

```python
def turn(data):
    return {"role": "user", "content": [
        {"type": "image", "source": {"type": "base64", "media_type": "image/png", "data": data}},
        {"type": "text", "text": "What speed am I going?"},
    ]}

message_list = [
    turn(example_base64),
    {"role": "assistant", "content": [{"type": "text", "text": "You are going 70 miles per hour."}]},
    turn(new_base64),
]
```

The notebook used two such examples before the real image. It also warns that few-shot prompting with images doesn't always work, though it is worth trying on each use case.